After talking through a travel plan with Claude, a user may want it kept as a Trello board. Asking Claude to create a board for the plan just discussed, an Italy trip in the example given by the Claude marketplace listing, is one way to do so. The listing files this use under "Capture and organize new ideas into an actionable plan", and the tool that makes it possible is the Trello connector on Claude.